Tomás, a product designer, wants to see how Claude is set up in his team's Slack channel. He opens his direct message with Claude, scrolls through old replies for a settings link, and finds none.

He is looking in the wrong conversation. With Claude Tag, replies in DMs carry no **Configure** link. In a channel, each Claude reply closes with a footer, and the **Configure** link in that footer opens a claude.ai page for that particular channel.

Tomás can go to the design channel and click **Configure** under any reply from Claude. If no reply is close at hand, he can post this in the channel:

```
@Claude !configure
```

Claude answers with a link to the same Configure page.